`/ip-legal:takedown`, the DMCA skill in the ip-legal plugin of Anthropic's claude-for-legal repository, addresses who is in a position to send a takedown notice. It notes that non-exclusive licensees typically cannot send takedowns on the licensor's work. The ownership question in Step 1 of its send mode looks for one of two answers: the sender owns the copyrighted work outright, or the sender holds an exclusive license that carries takedown authority.